# Where did it go? Tracing content after an Inference hooks refusal

An administrator in a Claude Enterprise organization hears that a colleague's chat message and, separately, a file upload were refused on claude.ai. Both refusals came from the AI security server, the service that Inference hooks consult for an allow or deny verdict. Here is where each trace can and cannot be found.

**The model.** The denied message never got there.

**The colleague's screen.** The blocked-by-policy notice opened with the text the server put in the verdict's `deny_reason` field. It continued with the administrators' standing message or, if they had not written one, with a built-in default pointing the user to them. An allowed request would have had the verdict `{"action": "allow"}` and run normally.

**The Activity Feed.** The organization's feed holds a record of each denial.

**The conversation.** The blocked message is still there on claude.ai. Each Claude product stores prompts and responses under its own data retention rules, with hooks on or off, and a denial does not erase the message.

**The Inference hooks system.** It has no copy of its own of the prompt or of any response. What it stores is the hook configuration and metadata about hook activity, such as verdicts, timestamps and request identifiers.

**The refused upload.** File checks are in beta and cover only some uploads on claude.ai. An upload that a check refuses is not stored. Once the verdict is in, the check keeps neither the file nor the file frame (the payload sent to the server), and its own records contain no file name, label or content.